A request to move to a newer Claude model that says nothing about which code to touch leads to a question first, with edits coming afterward. Claude wants to know whether to work on a list of files, one subdirectory, or the whole working directory. It makes no difference whether the project uses Claude Managed Agents (beta) or the Messages API. This scope check is part of `/claude-api migrate` in the `claude-api` skill.